**The Dashboard tag of the Zoom Phone API**

The Zoom Phone API groups its operations under tags, and the Dashboard tag is the group for metrics. According to the `phone.md` reference in the partner-built Zoom plugin of Anthropic's knowledge-work-plugins repository, the tag has 11 operations. Every one is a GET request, and every path begins with `/phone/metrics/`. The 11 divide into three operations on call logs, one on past calls, one on location tracking and six on emergency services.

The call log operations move from a list to a single call. GET `/phone/metrics/call_logs` lists call logs (`listCallLogsMetrics`). GET `/phone/metrics/call_logs/{call_id}` returns call details from the call log (`getCallLogMetricsDetails`), and GET `/phone/metrics/call_logs/{callId}/qos` returns the call's QoS, or quality of service (`getCallQoS`). The parameter is spelled `call_id` in the details path and `callId` in the QoS path.

Past call metrics have their own path, `/phone/metrics/past_calls`, with the operation ID `listPastCallMetrics`. Tracked locations are listed at `/phone/metrics/location_tracking` through `listTrackedLocations`.

The remaining six endpoints share the longer prefix `/phone/metrics/emergency_services/`:

```http
GET /phone/metrics/emergency_services/default_emergency_address/users
GET /phone/metrics/emergency_services/detectable_personal_location/users
GET /phone/metrics/emergency_services/location_sharing_permission/users
GET /phone/metrics/emergency_services/nomadic_emergency_services/users
GET /phone/metrics/emergency_services/realtime_location/devices
GET /phone/metrics/emergency_services/realtime_location/users
```

Five of the six end in `/users`. The exception, `realtime_location/devices`, lists the real-time location of IP phones (`listPhoneRealtimelocation`), while `realtime_location/users` lists real-time location for users (`listUserRealtimeLocation`).